A research librarian inspecting a draft trial forecast sees bracketed identifiers in the text and asks how they relate to the numbered notes in the finished report. For Anthropic's clinical-trial-forecast skill, in the anthropics/life-sciences repository, the report style guide keeps citations in six short bracket forms:

```
[NCT…]
[PMID …]
[DOI …]
[URL …]
[guidance: …]
[registry: …]
```

The renderer turns these into numbered footnotes, and full details go in an appendix. These citation brackets stay even though the same guide bans other bracketed shorthand from prose, such as `[estimate]` tags. To trace a claim, the librarian follows the short citation or its footnote and looks in the appendix for the full details.